A customer who wants Anthropic to bill the Claude usage inside a partner's software factory platform can do so by linking a Claude Platform organization in that product. Linking is possible if the organization is one that Anthropic bills directly. This arrangement is called linked billing, it is in beta, and Cosmos by Harness supports it according to the product's Claude Marketplace listing.